**Q: Our datasets live on the department cluster and they're big. I assumed Claude could only work with files uploaded to a chat, so structure prediction is out, isn't it?**

That assumption doesn't hold for Claude Science, the beta set of research tools in Claude. It can run large jobs where your data already is. Claude can work on your lab machine or on your cluster, and it can run AlphaFold2, Boltz-2 and other models on your own GPUs.

You need a Pro, Max, Ultra, Team or Enterprise plan with Claude Science turned on. On Team and Enterprise plans, an Owner sets it up once it is available for the organization.